Get Workspace is a Claude API endpoint that retrieves a single Workspace in an organization. It uses the HTTP method `GET` and the path `/v1/organizations/workspaces/{workspace_id}`, where the placeholder in braces is replaced with the ID of the Workspace to fetch. A successful call returns that one Workspace as a `Workspace` object.

```
GET /v1/organizations/workspaces/{workspace_id}
```